**Q: When the host switches chat off mid-session in a Zoom Video SDK web app, how does a participant's UI find out?**

Listen on the main client for the `chat-privilege-change` event. Its payload contains `chatPrivilege`, the new chat permission. The example in the Zoom plugin for Claude's chat guide disables the chat input and shows the notification "Chat has been disabled by host" when the value is `ChatPrivilege.NoOne`. For any other value it enables the input.

```javascript
client.on('chat-privilege-change', (payload) => {
  const { chatPrivilege } = payload;

  if (chatPrivilege === ChatPrivilege.NoOne) {
    disableChatInput();
    showNotification('Chat has been disabled by host');
  } else {
    enableChatInput();
  }
});
```